**Worktree isolation in Claude Code: when it starts**

Worktree isolation is the state in which Claude Code blocks certain tool calls from a session that runs in a git worktree, a separate working directory with its own files and branch. A session becomes isolated when you start it with `--worktree` but not `--tmux`, or when Claude moves it using the `EnterWorktree` tool.

```bash
claude --worktree feature-auth
```

For as long as the isolation lasts, the blocked calls are the ones defined by three checks: file edits, command working directory and git redirects.